**Checking whether an MCP server will report event type changes**

Asking for change notices does not guarantee receiving them. With the Model Context Protocol (MCP) Events extension, specified in SEP-3415 (Final, created 2026-10-05), the server's agreement shows up as an echo: the `eventsListChanged` field that the client put in its `subscriptions/listen` filter comes back when the server will honor it. Servers without `listChanged: true` in their declared capabilities (the setting defaults to `false`) omit the field. The message to inspect for this echo is `notifications/subscriptions/acknowledged`.